Priyanka inherits an older Windows desktop project that embeds Zoom, and before copying in sample code for tracking call quality she wants to know which release the sample was written against. The service-quality monitoring guide in the Zoom plugin for Claude (`partner-built/zoom-plugin` in the `anthropics/knowledge-work-plugins` repository) says so in its last line: "Based on Zoom Windows Meeting SDK v6.7.2.26830".

That statement covers the guide's contents, including the `ConnectionQuality` enum, query methods such as `GetVideoConnQuality`, `GetAudioConnQuality` and `GetSharingConnQuality`, the `onUserNetworkStatusChanged` callback, and the complete `QualityMonitor` C++ example class. Priyanka's next step is to compare v6.7.2.26830 with the SDK version in her project. If the two differ, she can check those names and signatures against the SDK she actually builds with.